**Q: Can Claude run my n8n workflows through the n8n plugin, or only look them up?**

Both are covered. The n8n plugin for Claude has five tools for finding, inspecting and running workflows. For finding and inspecting, `search_workflows` searches your workflows and `get_workflow_details` fetches the details of one. Running is handled by `execute_workflow`. The remaining two deal with executions, meaning the runs of a workflow: `get_execution` retrieves an execution and `search_executions` searches through them. The plugin's tagline in the Claude marketplace, "Access and run your n8n workflows", names both sides, so it is not limited to lookup.